**Unions in the Anthropic Go SDK's tool types**

Wherever the Claude API accepts or returns one of several shapes, the Anthropic Go SDK uses a union struct. Tool use involves three of them.

**Unions you build.** Each element of a request's `Tools:` slice is an `anthropic.ToolUnionParam`. A custom `ToolParam` named `t` enters it as `anthropic.ToolUnionParam{OfTool: &t}`. The tools that Anthropic defines each have their own `Of*` field:

```go
Tools: []anthropic.ToolUnionParam{
    {OfWebSearchTool20260318: &anthropic.WebSearchTool20260318Param{}},
    {OfBashTool20250124: &anthropic.ToolBash20250124Param{}},
    {OfTextEditor20250728: &anthropic.ToolTextEditor20250728Param{}},
    {OfCodeExecutionTool20260120: &anthropic.CodeExecutionTool20260120Param{}},
},
```

Field and struct names do not always mirror each other. `OfBashTool20250124` takes `ToolBash20250124Param`, and `OfTextEditor20250728` takes `ToolTextEditor20250728Param`.

**Unions you open with a type switch.** Response content arrives as `ContentBlockUnion` values. Writing `switch variant := block.AsAny().(type)` yields the concrete variant. When that variant is a `ToolUseBlock`, the call `variant.JSON.Input.Raw()` returns the tool input as raw JSON text, ready for `json.Unmarshal`.

**Unions you open with a `Type` check.** `CodeExecutionTool20260521Param` is a non-beta tool used on `client.Messages.New`, and it returns a `BashCodeExecutionToolResultBlock`. The `Content` of that block is itself a union, so its `Type` is read before any other field:

```go
case anthropic.BashCodeExecutionToolResultBlock:
    if b.Content.Type == "bash_code_execution_result" {
        for _, output := range b.Content.Content {
            fileIDs = append(fileIDs, output.FileID)
        }
    }
```

Each entry in `b.Content.Content` stands for a file that Claude wrote and carries one `FileID`.